**How to move Python code from Amazon Bedrock to Claude Platform on AWS**

Amazon Bedrock is run by AWS, while Claude Platform on AWS is run by Anthropic and reached through AWS infrastructure. These steps cover the habits that have to change when switching.

1. Install the SDK extra with `pip install -U "anthropic[aws]"` and replace `AnthropicBedrock` with `AnthropicAWS`.
2. State the region. Code that relied on the `us-east-1` fallback in `AnthropicBedrock` will not work as it stands, because `AnthropicAWS` has no fallback. Set `AWS_REGION` or supply the region to the constructor.
3. Provide the workspace ID, which directs traffic to your Claude workspace. It is mandatory and has no default. The environment variable is `ANTHROPIC_AWS_WORKSPACE_ID`.
4. Strip `anthropic.` from model IDs. That prefix belongs to Bedrock. Claude Platform on AWS takes the same bare strings as the first-party API, such as `claude-opus-5-6`.
5. Revisit any logic that avoids features because Bedrock lacks them. Bedrock's availability limits do not carry over, and the platform should be treated like the first-party Claude API.

```python
from anthropic import AnthropicAWS

client = AnthropicAWS()
client.messages.create(
    model="claude-opus-5-6",
    max_tokens=1024,
    messages=[{"role": "user", "content": "Hello"}],
)
```

If the application uses Managed Agents, check three differences from first-party: sessions run autonomously for at most 6 hours before reauthentication, self-hosted environments cannot attach memory stores, and self-hosted workers authenticate in their own way.